**How does "Overloaded" reach my code when I'm streaming from Claude?**

*We run two services, one on raw SSE and one on an Anthropic SDK. Do both see overload the same way?*

They see it differently. The Claude API might occasionally send an error inside the event stream, for example during high usage:

```sse
event: error
data: {"type": "error", "error": {"type": "overloaded_error", "message": "Overloaded"}}
```

Outside of streaming, an `overloaded_error` would normally correspond to an HTTP 529. Your raw SSE service gets it as the `error` event above and has to watch for it among the other events. The SDK-based service never receives that event. The SDK ends the stream, and whatever code is reading the stream gets an error instead, so that is where its handling belongs.